**Legacy ZDR alone doesn't unlock Claude Opus 5.6**

Legacy zero data retention (Legacy ZDR) doesn't extend to Claude Opus 5.6 automatically, and not every organization that has it is eligible. Three groups ask their account team to confirm eligibility: platforms that offer Claude to their own customers, organizations that use Claude through a cloud provider, and organizations with an Anthropic account team. An organization without an account team applies in the Verification Portal, unless it already qualifies for Enterprise Frontier Safeguards (EFS). Requests that use EFS and apps that use App Attest are outside these rules.